**What's the difference between Normal, Thinking, and Verbose in the Claude Desktop Code tab? My menu doesn't even list Thinking.**

These are the three transcript view modes, which set how much detail the chat displays. **Normal** collapses tool calls into summaries and shows full text responses. **Thinking** keeps tool calls collapsed into summaries and adds Claude's thinking. **Verbose** lays out every tool call, file read, and intermediate step Claude takes, along with Claude's thinking. As for the missing entry, Thinking only shows up in the menu once Claude has produced thinking in the session you're currently viewing, so a session with no thinking yet won't offer it.